**Q: How does Claude decide what deal goes in a win-back message?**

The owner decides. Anthropic's review-reputation skill, in the Small Business plugin, tells Claude to confirm what the owner can actually honor before drafting anything to lapsed customers, and never to invent a discount, credit, free service, or priority slot. The skill's sample prompt reads:

```
Before I draft these — what's actually on the table for a win-back?

  Something like a discount or a free check-up
  A straight personal note with no offer
  A call from you rather than an email

For the four highest-value names I'd suggest the call. An email to someone
who spent USD 9,000 with you reads as a mailing list.
```

The closing lines show the skill's preference for a personal call when the customer was a big spender.